**What can see model calls and a runner's starting secret in your network**

Model calls, claude.ai connector calls, and the session transcript travel from a Claude Tag self-hosted environment over connections to the Anthropic API. With default settings these are decrypted by the self-hosted Agent Proxy (public beta) when you run one to carry sessions' outbound traffic. A runner's starting secret is visible to it as well, whether that is the environment secret or the single-use secret of an on-demand runner, and it passes that secret to Anthropic for checking. Runner and session tokens accepted directly by the Anthropic API are held in its memory.